**`disableAllHooks` in Claude Code settings**

`disableAllHooks` is a Claude Code setting that temporarily turns off all hooks, the handlers that run at lifecycle events, while leaving their definitions in place. Add it to a settings file:

```json
{
  "disableAllHooks": true
}
```

One exception applies. Set in user, project, or local settings, it can't disable hooks that an administrator configured through managed policy settings. The switch covers hooks as a group, and Claude Code offers no way to disable an individual hook while keeping it in the configuration.